One branch handles everything in an energy auditor's agent loop: append the response, add a `user` message, send. The agent mixes its own slow simulations with lookups that the platform runs, and sometimes a lookup comes back without a result.

An async tool loop on the Claude Messages API needs three branches when a `server_tool_use` or `mcp_tool_use` block has no result, chosen by `stop_reason`:

- `pause_turn`: return the response as it is, with no `user` message following it. Late results, those for earlier calls, are sent after the next response that isn't paused.
- `tool_use`: answer the response's `tool_use` blocks together in one `user` message, and don't hold a call to the wait tool.
- Anything else, `max_tokens` for example: omit the response from `messages`.

The API runs the unfinished server tool or MCP connector call when the next request arrives.